In the compose file of the quickstart for MCP tunnels, a Claude Platform research preview, one container points at `http://localhost:8080`, the port on which the proxy listens. It sits on the proxy's network through `network_mode`, and the tunnel token copied from the Claude Console reaches it from the environment:

```yaml
command: tunnel --no-autoupdate run --url http://localhost:8080
environment:
  - TUNNEL_TOKEN
network_mode: "service:mcp-proxy"
```

These lines belong to the `cloudflared` service, whose `cloudflare/cloudflared` image is pinned by digest.